Anthropic's Small Business plugin for Claude may show a duplicate listing if a tool was connected before the plugin was installed. The tool can appear once under the user's own connectors and once on the plugin's Connectors tab. Both entries refer to the same tool. Either one works, the plugin uses whichever is authorized, and connecting both is never necessary.